**After a restart, conversations go back to the model that refused them. Can I fix that?**

*Claude Go SDK with `betafallback.BetaRefusalFallbackMiddleware()`. I thought the API tracked the fallback for me.*

The record is `BetaFallbackState`, which the client-side fallback middleware (beta) keeps in memory, so a restart loses it. Store its index and set that on a new state:

```go
saved := state.Index()

restored := &betafallback.BetaFallbackState{}
restored.SetIndex(saved)
```

The accessor is `index` in Python, TypeScript, PHP, and Ruby, `Index` in C#, `Index()` and `SetIndex()` in Go, and `index()` in Java.

Be careful when a deploy also edits the fallback list. The index is a position in that list and not a model name, so a state used with a shorter list raises an error.